**Thinking blocks from Claude Opus 4.8, Sonnet 5, Haiku 4.5, and earlier**

Claude Opus 4.8, Claude Sonnet 5, Claude Haiku 4.5, and earlier Opus, Sonnet, and Haiku models form one group for thinking block compatibility. A thinking block holds Claude's reasoning from a previous turn. Every Claude model reads blocks produced by this group, while the group's members read blocks only from one another. Claude Opus 5 sits outside the group: it reads its own blocks and the group's blocks, and nothing else.